A small team builds a customer-support chatbot whose backend sends a key with each request and has no code for AWS request signing. Its principal already has `aws-external-anthropic:CreateInference`, yet that action only covers the route `POST /v1/messages`.

On Claude Platform on AWS, the permission for key-based sign-in is separate. `CallWithBearerToken` is an authentication-layer IAM action that authorizes a principal to authenticate with an API key (a bearer token) instead of AWS SigV4. It maps to no API route.

The team therefore grants it next to the route-mapped actions the key holder should perform. For the chatbot, that means `aws-external-anthropic:CallWithBearerToken` together with `CreateInference`, plus `CountTokens` if the backend also calls `POST /v1/messages/count_tokens`.